Niteshift's multi-agent orchestration is a feature of its cloud agent platform, which is powered by Claude. A user gives agents a goal to reach, and the agents spin up multiple dev environments. Niteshift names two uses for those environments: supporting scaled experimentation, and supporting sub-agent delegation, in which work is handed to sub-agents.